For a crop-rotation planner used by small farms, a developer wrote one helper that silently replaces whatever file already sits at the target path. Both "new file" and "move file" requests go through it. The planner runs `claude-opus-5-6` with the Claude API's memory tool, where the application's handler carries out the file commands Claude requests, and those two commands deserve different treatment.

For `create`, replacing is acceptable. The tool description tells Claude that `create` "creates or overwrites" a file, so calls on existing paths should be expected. The reference behavior is to return `"Error: File {path} already exists"`, and overwriting is a valid alternative.

For `rename`, the handler should not overwrite. If moving `/memories/plan_draft.txt` to `/memories/plan.txt` would land on an existing file, leave both untouched and return `"Error: The destination /memories/plan.txt already exists"`, following the template `"Error: The destination {new_path} already exists"`.